To save time, Marco gave his restaurant-booking server one tool that does everything. It is called `api_request`, and a `method` parameter decides whether it reads a reservation, creates one, or cancels one. It works in his own tests, and he plans to submit the server to Anthropic's directory as an MCP connector, meaning a server whose tools Claude can call.

That design is rejected in Anthropic's connector directory review. A single tool may not accept both safe HTTP methods, such as GET, HEAD, and OPTIONS, and unsafe methods, such as POST, PUT, PATCH, and DELETE. A catch-all `api_request` tool with a `method` parameter is exactly the pattern to avoid, and Marco's tool sends GET for lookups alongside POST and DELETE for changes.

Before submitting, he needs to move the lookups into a read-only tool and the changes into one or more write tools.